**Placement rules for `search_result` blocks: identical across Claude products?**

They differ. A `search_result` block, the content type that lets Claude cite your own documents, has two legal positions in the Messages API and one in Managed Agents.

| Product | Inside a tool result | Directly in a user message |
| --- | --- | --- |
| Messages API | Accepted | Accepted |
| Managed Agents | Accepted | Not accepted |

A Messages API app can therefore either return the blocks from a custom tool or place them at the top level of the user's turn. A Managed Agents app has to deliver them as the result of a tool call. Managed Agents has two further conditions: set `citations.enabled` to `true` in each block, and expect no citations in `agent.message` events.